**Worked example: building a gateway's model-to-limit table**

A gateway in front of the Claude API needs to know which rate limit group each request counts against. Claude Platform's Rate Limits API supplies this through its organization list endpoint, called with Admin API credentials. Here the Python SDK builds a lookup table at startup:

```python
client = anthropic.Anthropic()

table = {}
for entry in client.organization.rate_limits.list(group_type="model_group"):
    for model in entry.models:
        table[model] = {limit.type: limit.value for limit in entry.limits}
```

A dictionary keyed by model string works because each string accepted by the Messages API belongs to one `model_group` entry and no other. Aliases need no special handling: `claude-sonnet-4-5` and the dated `claude-sonnet-4-5-20250929` are both the kind of string that `models` lists. A gateway serving several organizations should build a table for each, as the list reflects the models that organization has access to.

The SDK iterator retrieves extra pages itself. A hand-written HTTP client has two options on either list endpoint, organization or workspace. It can leave out `limit` and receive all remaining entries, with `next_page` set to `null`. Or it can send a `limit` between 1 and 1,000. When that truncates the list, `next_page` contains a cursor, which the client sends as `page` along with unchanged filters, here `group_type=model_group`, looping on `next_page` until it has every entry.

The gateway can't extend the table to token counting, file or skill traffic this way. The `group_type` values `token_count`, `files` and `skills` are valid, but each returns empty `data`, since the list endpoints omit limits for the Token Counting API, Files API and Skills API.